# Decision guide: which usage number belongs in a Claude Code status line

The Claude Code status line displays the output of a script that reads session JSON on stdin. That JSON offers several measures of consumption, each suited to a different question.

**"Roughly what has this session cost?"** Use `cost.total_cost_usd`. Claude Code computes this estimate client-side at list price, unless a `modelPricing` table is in effect, so the actual bill may differ. Running `/clear` starts a new session and puts the figure back at $0.

**"How long have I been working, and how much of that was waiting?"** Compare `cost.total_duration_ms` with `cost.total_api_duration_ms`. The first is wall-clock running time, which accumulates across resumes and leaves out periods when the session isn't running. The second is time spent waiting for API responses. Both are in milliseconds.

**"How much code changed?"** `cost.total_lines_added` and `cost.total_lines_removed` count the lines.

**"How close am I to a rate limit?"** `rate_limits.five_hour.used_percentage` and `rate_limits.seven_day.used_percentage` give the share of each limit consumed, from 0 to 100. The matching `resets_at` fields state when each window resets, in Unix epoch seconds.

**"How much of my spend limit is gone?"** This applies behind a Claude apps gateway. With Claude Code v2.1.251 or later, `rate_limits.spend_limit.used_percentage` and `rate_limits.spend_limit.resets_at` show the portion used and when the period resets. For dollar amounts, the same object offers `used_usd` (estimated spend), `limit_usd` and `period`. These three need v2.1.284 or later on both Claude Code and the gateway, and they can be absent, so a script should fall back to the percentage.